A backend developer is writing a dispatcher that sorts the browser actions in a model's replies, and she wonders whether each action needs its own parser. In the Claude Messages API, the browser toolset's tool use blocks share one shape, so one outer parser can handle them. `BrowserMiddleClickToolUseBlock`, `BrowserMouseMoveToolUseBlock`, `BrowserNavigateToolUseBlock`, `BrowserNewTabToolUseBlock` and `BrowserReadConsoleToolUseBlock` each carry six fields:

- `type`, which is `"tool_use"` and defaults to that value
- `id`, a string matching `^[a-zA-Z0-9_-]+$`
- `caller`, a `ToolUseCaller` telling which party invoked the call
- `input`, whose type depends on the action
- `name`, fixed for each block type
- `toolset_name`, always `"browser"`

Only the value of `name` and the type of `input` are particular to an action. She checks for `toolset_name: "browser"`, then branches on `name`: `"navigate"` comes with a `BrowserNavigateInput`, and `"new_tab"` with a `BrowserNewTabInput`.